**Letting an access bundle apply beyond member-only channels**

Channels with guests and Slack Connect channels can be covered by a Claude Tag access bundle if an Owner allows it, so a bundle is not confined to member-only channels. The Owner makes this choice in Claude Tag settings. The Claude Code changelog records the capability under version 2.1.275 and names it attach conditions.